An IT administrator at a design firm keeps a spreadsheet of the roles in her company's Claude organization, typed in by hand. She suspects it has gone stale and wants a script to fetch the list instead.

The List Compliance Roles endpoint of the Claude Compliance API fits, because it returns the list of roles for one organization. It is a GET request to `/v1/compliance/organizations/{org_uuid}/roles`, where `{org_uuid}` is replaced by the organization's UUID:

```bash
curl https://api.anthropic.com/v1/compliance/organizations/$ORG_UUID/roles \
    -H 'anthropic-version: 2026-10-21' \
    -H "Authorization: Bearer $ANTHROPIC_COMPLIANCE_API_KEY"
```

The roles arrive in the response's `data` array, each with an `id`, `name`, `description` and two timestamps that can fill her columns. If `has_more` is `true`, further roles remain, and she fetches them by passing the `next_page` value as the `page` query parameter.